# Troubleshooting: an MCP Inspector CLI load test exits with an error

These entries cover `mcp-inspector --cli` runs started with `--method tools/call --load`.

**Exit `1`, `load_args_invalid`.** Check two places.

- A `{{rand:<min>-<max>}}` placeholder, which yields a random integer in an inclusive range, has reversed or out-of-range bounds. `{{rand:50-1}}` is reversed; write `{{rand:1-50}}`. This is caught before anything connects.
- The `--load-args-file` can't be read, or one of its lines is not a JSON object.

**`--load-args-file` won't run with `--load-scenario`.** The two can't be combined. A scenario, the weighted mix of tool, resource and prompt calls, keeps its arguments in each step's `args`.

**Exit `1`, `load_scenario_invalid`.** Every problem with the scenario file ends this way, before any connection is made. An unrecognised key in a step counts, so `"argument"` typed in place of `"args"` stops the run and does not quietly send empty arguments.

**Exit `5`, `tool_not_found`.** A scenario step names a tool that is missing. Tools are verified before the clock starts.

**The run completes, but one scenario step shows only `errors`.** Look at that step's `uri` or `prompt`. Resources and prompts get no advance check, because a server may serve URIs or prompts that it doesn't list. A wrong one surfaces as failures in that step's `errors` count.

**`--output-format` is refused.** That flag is not allowed with `--load`. Remove it; `--output <path>` on its own writes the per-call NDJSON file.

**Exit `1`, `output_write_failed`.** The file named by `--output` couldn't be written. The summary is printed before the exit, so the run's totals are still on stdout.